# Code review: a Bash script that calls Claude Code

**Submitted code**

```bash
claude -p $QUESTION
cat followup.txt | claude --continue
cat extra.txt | claude -p --continue
```

**Line 1.** If `QUESTION` is unset, the unquoted variable disappears and the shell runs plain `claude -p`. Passing `-p` (long form `--print`, Claude Code's non-interactive mode) with no prompt and nothing piped on stdin fails with `Error: Input must be provided either through stdin or as a prompt argument when using --print`. A one-shot call takes its prompt in one of two ways: `claude -p "your question"` or `echo "your question" | claude -p`.

**Line 2.** The script wants a printed reply, but without `-p` this asks for an interactive session. Add the flag. It combines with `--continue` and with `--resume <session-id>`, and the prompt can arrive as an argument or on stdin.

**Line 3.** The flags are right, but nothing checks the file. Should `extra.txt` contain only spaces, tabs, or newlines, `claude` exits with `Error: Input contained only whitespace. Provide a prompt with text through stdin or as a prompt argument when using --print`. Claude Code refuses such a prompt because the API rejects messages with no visible text. Before v2.1.229, it sent the blank message and the API answered with a 400 error, so older installations fail with a different symptom.

**Requested revision**

```bash
ask() {
  local text="$1"; shift
  if [ -z "${text//[[:space:]]/}" ]; then
    echo "Prompt has no visible text" >&2
    exit 1
  fi
  echo "$text" | claude -p "$@"
}

ask "$QUESTION"
ask "$(cat followup.txt)" --continue
ask "$(cat extra.txt)" --continue
```

Each prompt built from a variable or file is now tested for visible text before Claude Code is called.